Quotes at a 3D-printing shop depend on Claude's scripts estimating material use, and the developer is writing one handler for "ran too long." One handler has to recognize two signals, because the Claude API's code execution tool has two separate timeouts. The first applies to programmatic tool calling, where sandbox code calls the request's other tools. A Python cell there that exceeds the 90-second wall-clock limit comes back as a normal code execution result, with a non-zero `return_code` and a `detection_timeout` status message in its output. The second applies to an entire tool call: when it exceeds the maximum execution time, the API returns the `execution_time_exceeded` error code. The shop's handler should look for the error code, and should also inspect ordinary results for a non-zero `return_code` together with `detection_timeout`.